**Upgrade planning note: leaving an older Claude model to gain `inference_geo`**

*Situation.* An application calls the Messages API with an Opus model from before version 4.6. The developers want to use `inference_geo`, the data residency parameter that selects `"us"` or `"global"` inference, and they may later run on more than one platform.

*Why the current model cannot stay.* Support among Opus and Sonnet models begins at 4.6. Older models reject a request containing the parameter with a 400 error.

*Smallest version step.* Four models in the Claude 4 series are listed as supporting data residency: Claude Opus 4.6, Claude Opus 4.7, Claude Opus 4.8 and Claude Sonnet 4.6.

*Portability.* All four belong to the group of fourteen models supported on the Claude API, on Claude Platform on AWS and on Claude Models on Google Cloud (Anthropic managed). The other ten in that group are Claude Opus 5, Opus 5.5 and Opus 5.6; Claude Sonnet 5, Sonnet 5.5 and Sonnet 5.6; Claude Fable 5, Fable 5.1 and Fable 5.2; and Claude Haiku 5.5. Any of the fourteen keeps `inference_geo` usable through the Messages API after a move among those three platforms.

*Data handling status.* Data residency is eligible for HIPAA readiness. It is also eligible for zero data retention, although restrictions apply to the models classed as Covered Models. The endpoint named for these statuses is `/v1/messages` with `inference_geo`, which is the call this application makes.

*Cost.* For Claude 4.6 and later models, `"us"` is billed at 1.1x the standard rate on input tokens, output tokens, cache writes and cache reads. `"global"` stays at standard pricing.